Hamid runs a small agency and shares two kinds of task links with his contractors: some for investigating a problem first, others for getting straight to the changes. He has been adding a note that says which setting to pick.

The `mode` parameter of a `https://claude.ai/code/new` link sets the Claude Code permission mode on the Claude mobile app's new-session page. `mode=plan` selects Plan mode. `mode=code` depends on the kind of session: it selects Accept edits mode for a cloud session, which runs on cloud infrastructure, and Manual mode for a Remote Control session, which runs on the person's own computer.

```text
https://claude.ai/code/new?repo=acme/web-gateway&mode=code
```

On some Android accounts, the app ignores `mode=code`. When the app isn't installed, the link opens in the browser and `mode` is ignored entirely.